**Ways to split token usage**

Token usage can be split by identity (`actor`, `actor_type`, `api_key_id`, `user_profile_id`), by organizational unit (`organization_id`, `workspace_id`, `rbac_group_id`, `claude_project_id`), by `agent_id`, `deployment_id`, `environment_id` or `session_id`, by Slack-related values (`claude_tag_category`, `claude_tag_user_id`, `slack_channel_id`), or by `model`, `product`, `service_tier`, `speed`, `context_window` and `inference_geo`. Of these 21 dimensions, one request may use no more than 5. They are passed in `group_by[]` on the Claude API's beta Get Token Usage By Dimension endpoint, `GET /v1/organizations/analytics/usage`.

```
group_by[]=workspace_id&group_by[]=service_tier&group_by[]=speed
```